Ship it or report honestly: an eval-driven search for a lower-cost Claude app finishes in one of these two ways. Shipping follows when the candidate configuration clears the gates of the confirming check. Reporting follows when it does not, and what gets reported is the best configuration that satisfied its gates, described as it actually measured. Prompt rounds, effort cuts and the model×effort walk each have their own stopping signals, but the choice between these two endings belongs to the joint confirm.